**Resuming a cut-off answer once, in Python**

Getting the rest of a paused Claude API answer takes three checks: the stop is one of three types that can pause, a token is available, and there are complete blocks to append. An empty `content` only skips the append, and the second request still goes out. This Python SDK program applies the pattern with the Resumable Messages beta:

```python
import anthropic

client = anthropic.Anthropic()
messages = [{"role": "user", "content": "Write a 20,000-word guide to SQL indexes."}]

with client.beta.messages.stream(
    model="claude-opus-5-6",
    max_tokens=32768,
    messages=messages,
    resumption={"type": "enabled"},
    betas=["resumption-2026-10-08"],
) as stream:
    paused = stream.get_final_message()

resumption = None
if details := paused.stop_details:
    match details.type:
        case "max_tokens" | "server_timeout" | "pause_turn":
            resumption = details.resumption

if resumption and resumption.type == "available":
    if paused.content:
        messages.append({"role": "assistant", "content": paused.content})

    with client.beta.messages.stream(
        model="claude-opus-5-6",
        max_tokens=32768,
        messages=messages,
        resumption={"type": "enabled", "token": resumption.token},
        betas=["resumption-2026-10-08"],
    ) as stream:
        resumed = stream.get_final_message()
    print(resumed.stop_details)
```